The incident.io connector for Claude does analysis as well as incident handling. Its Claude marketplace listing names three things it can analyze: incident trends, escalation response rates and alert noise. The stated scope of that analysis is "across your organization", meaning the organization of the user who has added the connector to Claude.